Health Connect, Android's central store for fitness data, gives Claude for Android permission-based read access to activity metrics, workouts, and vitals. Activity metrics are steps, distance, floors climbed, active calories, and exercise duration. Workout data covers the type (running, cycling, strength training, and so on), duration, distance, heart rate data, and calories burned. Vitals include heart rate, resting heart rate, heart rate variability (HRV), blood pressure, respiratory rate, and blood oxygen. These health features are in beta on Pro, Max, and Ultra plans only, require Android 14 or later, and are limited to US users.